A small studio has a journaling app with a backend written against the OpenAI SDK and a Swift client built on Apple's Foundation Models framework. The team wants to see how Claude handles its prompts without rewriting either side first.

For the backend, OpenAI SDK compatibility is a layer that lets code call the Claude API with the OpenAI SDK. It is meant for testing and comparing models, which matches this evaluation: the existing client code can send the same journaling prompts to Claude for a side-by-side look.

For the client, Apple Foundation Models is a Swift package that makes Claude available as a language model in Apple's Foundation Models framework. Both options are Messages API features.